Removing a plugin from a Claude Tag Bundle, which loads plugins into Claude's Slack sessions, is not always easy to reverse. The Claude Tag API (beta, Claude Enterprise only) cannot add certain removed plugins back, and a plugin limited to a group of members is one example. Organizations with restricted changes face a broader limit, as they might not be able to restore any removed plugin.